**Do I really have to copy tool definitions around to get a stable MCP tool list in a chat? I'd rather not write that code.**

You can skip it for a continuing conversation. With Claude's MCP connector (beta) under `mcp-client-2026-09-15` or `mcp-client-2026-11-21`, the API records a server's tools in an `mcp_tool_listing` block at the start of the assistant message. Two conditions make it reuse that record on later turns: return the assistant message unchanged, listing block included, and keep sending the same MCP beta header. The Messages API then works from the recorded list and doesn't ask the server again. Copying the block's `tools` into the server's `mcp_toolset` is the alternative for when you want to set the pin yourself.